A hobbyist story-writing app has a small tool for opening messages that were flagged. It starts failing with 401, and the developer searches the configuration for a stale API key but finds that the tool sends none.

That setup is legitimate. On the Compliance API, a flagged message read that sends an access token needs no key. The token is the credential, and the read returns a 401 error when the token is invalid, expired or revoked.

The developer should therefore examine the access token instead of the organization's keys. The 401 remedies for a Compliance Access Key (`sk-ant-api01-...`) or Admin API key (`sk-ant-admin01-...`), such as re-enabling a disabled key, concern requests that carry a key. A 401 is not a status to retry unchanged. If the problem goes to support, include the value of the `request-id` response header.